Pulling Anthropic-hosted session data over HTTPS with an existing Compliance Access Key needs no infrastructure on your side, but neither local nor remote sessions in the Claude Enterprise Compliance API say which terminal type or workspace paths were involved. Getting that host and device metadata means accepting a pushed stream: you run a collector and storage, and an admin sets the OTLP endpoint and content-capture settings. That route is OpenTelemetry logging, offered for Cowork and Claude Code.